**The single request as the starting point on Claude Platform**

A single request, meaning one Messages API request with one answer back, is where a feature built on Claude should start. It is the simplest of three options. The next is a workflow, in which code runs several requests in a set order, and the last is an agent, which picks its own steps. A developer moves up to the next option only when a test shows that the simpler one falls short.